After five rewrites of her customer-support Agent Skill's `description`, Elena was about to ship the fifth simply because it was newest and aced the prompts she had been tuning against. Her notes showed that version three had done better on the prompts she had held back.

The best iteration of a skill description is chosen by its validation pass rate: the fraction of queries in the validation set, the held-back queries never used to guide changes, that passed. Train set scores do not decide it, and neither does recency.

The winner may well be an earlier draft, because later iterations can overfit to the train set. Elena compares the validation pass rate of all five versions, finds version three highest, and puts that text in her `SKILL.md` frontmatter.